The outreach-composer skill is part of Anthropic's Small Business plugin, published in the GitHub repository anthropics/knowledge-work-plugins. It includes an output template, stored at `small-business/skills/outreach-composer/reference/output_template.md`, that tells Claude to present an outreach sequence (a series of messages to a prospect) for the business owner's approval before anything queues. The layout follows one assumption about the reader: the owner reads message one closely and skims the rest.